**Design note: why a new Claude workspace takes two Terraform configurations**

*Goal.* Create a workspace on the Claude API with the Anthropic Terraform provider, then manage Claude Managed Agents resources inside it.

*Constraint.* The provider authenticates before it plans, and the credential decides which workspace it works in. Managed Agents resources handled by the default (unaliased) provider block go to the workspace where that block's credential acts, and the workspace must already be there at plan time. A single `terraform apply` consequently can't create the workspace and also manage those resources in it.

*Design.* Configuration A creates the workspace plus a Workload Identity Federation rule for it. Such a rule lets a workload, for example a GitHub Actions run, exchange its identity token for a short-lived access token. Configuration B runs with a credential for the new workspace and holds the Managed Agents resources.

*Scope of the rule.* A rule that is written through the API can have an `oauth_scope` of `workspace:developer` or `workspace:inference` and nothing else. Configuration A uses `workspace:developer`, which lets the workflow manage resources inside the workspace. A rule with another scope, `org:admin` for instance, is managed in the Claude Console.

*Guard.* Configuration B sets `workspace_id` in its provider block. If the credential turns out to act in some other workspace, the provider stops. One credential type changes the meaning of the argument: with a personal or service account key that is scoped to the organization, `workspace_id` is what selects the workspace, in place of the credential.